With Anthropic's qualifying-customer file and matching script already in hand, a developer at a menu-translation kiosk company assumes that she can start registering restaurant chains. She plans to borrow whatever credential a teammate has lying around.

Onboarding to Enterprise Frontier Safeguards (EFS) on Claude Platform has four prerequisites, and she holds two: the eligibility list and the matching script. The third is setup, meaning that her organization is set up to offer EFS. The fourth is a credential for onboarding calls, with two conditions. It has the Developer role or higher, and it comes from the organization that carries the customers' traffic.

A credential from the company's internal organization, or one with a role below Developer, doesn't meet the requirement, so she checks both points before making any user profile calls.